**Does the type of fallback change where follow-up messages go?**

It doesn't change the destination. Imagine two chat apps built on Claude Fable 5.1, each with a refused request that Claude Opus 5 went on to answer. In both apps, the user's follow-up messages remain with Claude Opus 5. What differs is the mechanism behind that result. The app that uses Claude Platform's server-side fallback gets it through sticky routing. The app that uses client-side fallback gets it through that feature's fallback state.